`data/Sample Sublease Agreement.pdf` is the sample legal document in the Claude Cookbook guide "Summarization with Claude" (August 7, 2024). It is a publicly available Sublease Agreement sourced from the sec.gov website, and the guide's Python code points to it through one variable:

```python
pdf_path = "data/Sample Sublease Agreement.pdf"
```

A different PDF can be tested by importing it into the directory and changing the value of `pdf_path`.